**Q: The memory tool runs in my own application, so it counts as "my" tool for fine-grained input streaming in the Claude API, right?**

No. The per-tool switch for that behavior is `eager_input_streaming`, and the Claude API offers it on user-defined tools only. The memory tool (`memory_20250818`) is an Anthropic-provided client tool: your application executes it, but Anthropic defines its schema, so it doesn't take the property. Anthropic's other client tools and its server tools, such as web search, don't take it either.

On a tool that you define yourself, `true` enables fine-grained input streaming for that tool:

```json
"eager_input_streaming": true
```

Setting it to `false` keeps standard buffered streaming for that tool.